**`code_challenge_method=S256` in Claude connector sign-in**

`code_challenge_method=S256` is the PKCE (RFC 7636) setting that Claude sends, together with a `code_challenge` value, on every OAuth authorization request it makes for a remote MCP server. The client registration mechanism makes no difference: Dynamic Client Registration (DCR), a Client ID Metadata Document (CIMD), Anthropic-held client credentials and credentials entered at connection time all get the same treatment. An authorization server behind a Claude connector therefore has to support S256 PKCE. The requirement covers claude.ai, Claude Desktop, Claude mobile, Claude Code and Cowork, which share one authentication infrastructure.